Anthropic's `k12-lesson-differentiation` skill sets a naming rule for the chat message that delivers its documents. When that message mentions the tier sheets, which are the student documents for below, at and above grade level, Claude uses their group names. The association between a name and a level is noted once. The skill's own example is "Group A = below grade level".